**Q: One Messages API request from Tuesday has no span in our observability platform. Can I ask the Claude API to replay it?**

If the span was lost, no. The Claude API exports OpenTelemetry spans on a best-effort basis: a span can be lost before it is delivered to your destination (the OTLP endpoint you registered), and the API can't send a lost span again. The limited retries after certain delivery failures don't change that.

Loss isn't the only explanation for a gap. The API emits no span for a request whose `traceparent` header has the sampled flag off. It also drops the spans for a destination that is disabled, and it sends spans only to destinations that cover the workspace where the request ran.